**Q: I'm new to this, so let me check my understanding. If I use the BioRender connector in Claude, I can see the results in the chat itself and then jump over to BioRender to finish the work?**

You have it right. The Claude marketplace listing for the BioRender connector states that results and previews appear right in your conversation, so you can view what a search or a figure request returned while staying in Claude. Every item also links back to BioRender. Following the link lets you open that item in BioRender and keep editing it there. The conversation is where you search, generate and preview, and BioRender is where you continue the edits.